**Claude built me a great clickable persona explorer, but our executives will never click through it. They read documents on their own time. Do I have to write it up myself?**

Claude can do the write-up. In the same conversation, ask it to turn the analysis behind the interactive artifact into a written report. The result is a narrative document that leadership can read asynchronously, with findings and implications spelled out so that nobody has to explore the artifact. Ask it to include the behavioral segments it found, what each segment needs, the friction points in the customer journey, and specific recommendations for your product roadmap.